**Twenty seats: the floor for Claude Enterprise**

Twenty is the smallest number of seats that an organization can hold on this plan. Suppose a company has 14 people who need Claude: a count of 14 seats falls short of the requirement, and the company would still need at least 20. That 20-seat minimum is a requirement of Claude Enterprise plans.